A manufacturing firm hosts its own GitLab server and keeps its plugin marketplace there. Marek has just inherited the administrator role and wants to know who first set up the sync, and to which server it pointed.

The Claude Compliance API feed records that moment as `gitlab_configuration_created` (object `GitlabConfigurationCreated`): an organization admin created a self-managed GitLab configuration for syncing plugin marketplaces.

```
GET /v1/compliance/activities?activity_types[]=gitlab_configuration_created
```

Every such activity carries a required `gitlab_configuration_id`, the ID of the GitLab configuration. Three optional fields describe the setup: `display_name`, `hostname` (the hostname of the GitLab instance) and `port`, a number. Any of the three may be absent or null. Marek reads `actor` to see who created the configuration and `hostname` to see which server it named.